Uploading a file, handling a dialog, filling in a form, typing, clicking and moving between pages are all interactions that a coding agent can perform in a live Chrome browser when it has tools for them. Browser automation of this kind is one of four areas covered by the 29 tools of Chrome DevTools MCP, the Chrome DevTools plugin listed in the Claude marketplace.